**Code review: a cleanup script for Managed Agents session resources (PHP)**

A pull request adds a script that uses the Claude PHP SDK to attach a file to an open Claude Managed Agents session, print the session's resources and later detach the file. A resource is an item attached to a session, such as a file or a memory store. The review raised three points.

**The return value of `add` was discarded.** Attaching a file produces a resource with an ID of the form `sesrsc_01ABC...`. That is a different value from the file ID, and detaching uses it. The reviewer asked for the result to be stored:

```php
$resource = $client->beta->sessions->resources->add(
    $session->id,
    type: 'file',
    fileID: $file->id,
);
```

**The loop read `id` on every entry.** The author's test session held only files. A session with a memory store also lists an entry of type `memory_store`, and such entries have no `id`. The fix checks `type` first:

```php
$listed = $client->beta->sessions->resources->list($session->id);
foreach ($listed->data as $entry) {
    if ($entry->type === 'memory_store') continue;
    echo "{$entry->id} {$entry->type}\n";
}
```

**The delete call led with the session ID.** The author had copied the pattern from `add` and `list`. For `delete`, the resource ID is positional and the session is named through `sessionID`:

```php
$client->beta->sessions->resources->delete($resource->id, sessionID: $session->id);
```

The author asked whether `$client->beta->sessions->delete($session->id)` would be simpler. The reviewer answered that this call deletes the whole session, which goes beyond a script meant to detach a single file.